**What URL do I hit to get the run history of my Managed Agents deployments? Do I POST a filter object?**

No POST is involved. List Deployment Runs, a beta endpoint of the Claude API, is a GET request to `https://api.anthropic.com/v1/deployment_runs`. A deployment run is the record of one time a deployment fired, either from its cron schedule or manually. The simplest call carries no request body and no query parameters:

```bash
curl https://api.anthropic.com/v1/deployment_runs \
    -H 'anthropic-version: 2026-10-21' \
    -H 'anthropic-beta: managed-agents-2026-04-01' \
    -H "Authorization: Bearer $ANTHROPIC_API_KEY"
```

Called this way, it lists runs across all deployments in the workspace, 20 per page by default. Filters such as `deployment_id`, `has_error` and `trigger_type` are optional query parameters on the URL, not fields in a body.